**How do I tell "waiting on me" from "time to stop" when a Claude Managed Agents session reports idle in Java?**

Look at the stop reason on the idle event. `event.isSessionStatusIdle()` identifies the event, and `stopReason().isRequiresAction()` separates the two cases. True means the session is waiting on you, so the client keeps streaming. Any other stop reason ends the loop:

```java
for (var event : stream) {
    if (event.isSessionStatusIdle()) {
        if (!event.asSessionStatusIdle().stopReason().isRequiresAction()) break;
    }
}
```

`stream` is the result of the beta call `client.beta().sessions().events().streamStreaming(session.id())`, and iterating it this way needs Anthropic Java SDK 3.3.0 or later. An unconditional `break` on idle would leave the loop while the session is still waiting for your answer to a paused tool call.